A developer at a gardening marketplace points a test workspace at Claude Fable 5.2, and requests on the Claude API fail. She learns that her organization has a legacy zero data retention (Legacy ZDR) arrangement.

Claude Fable 5.2 and Claude Mythos 5.2 are designated Covered Models, and they require 30-day data retention, just like Claude Fable 5.1 and Claude Mythos 5.1. Under Legacy ZDR they are unavailable unless Anthropic expressly authorizes it. On the Claude API, a request fails when it comes from an organization or workspace that lacks 30-day retention.

Her organization can contact its Anthropic account team, or it can configure retention for individual workspaces, such as the one that will call Claude Fable 5.2. For other platforms, the details are given per platform in the model-specific data retention requirements.